**Q: How should a finished-task message from Claude Fable 5 be ordered? Mine tell the whole story chronologically and bury the result.**

Result first, reasoning second. The core of a brevity prompt for Claude Fable 5 is "Lead with the outcome," which defines what the opening sentence must deliver:

```text
Lead with the outcome. Your first sentence after finishing should answer "what happened" or "what did you find": the thing the user would ask for if they said "just give me the TLDR." Supporting detail and reasoning come after.
```

After a debugging session, that means the first sentence names the bug that was found or says that the fix is in. The investigation isn't thrown away. It moves below the answer, where anyone who wants the supporting detail can keep reading.